Converting an ordinary Claude API call in Go into a streamed one leaves the arguments alone and changes the left side of the assignment. Where `message, err := client.Messages.New(...)` yields two values, the streaming form in the Anthropic Go SDK yields one:

```go
stream := client.Messages.NewStreaming(context.TODO(), anthropic.MessageNewParams{
	Model:     anthropic.ModelClaudeOpus5_6,
	MaxTokens: 1024,
	Messages:  messages,
})
```

Events are then consumed in a `for stream.Next()` loop that reads `stream.Current()`. The error check moves below that loop, to `stream.Err()`. The method that opens this stream is `client.Messages.NewStreaming`.